**Plain text only, or can Claude post something richer to RingCentral team chats?**

Richer formats are supported. The RingCentral Chat plugin, which connects Claude to RingCentral Team Chat, can send Adaptive Cards. These cards present a message in a rich, interactive and structured form within team chats. The plugin's listing names the feature "Rich Content & Adaptive Cards," and its tool list includes one called `manage_adaptive_card`. Since the integration is currently in Beta, the listing warns that functionality and server features may evolve based on community and user feedback.